When no rule allows an agent to reach a given tool, file, network connection, or piece of data, the attempt is blocked, and each decision is written to a log. This is how NVIDIA OpenShell operates, according to Anthropic's Claude changelog entry of Sep 28, 2026. The entry's wording is that OpenShell "blocks anything a rule doesn't allow and logs every decision." OpenShell can be used as the runtime for self-hosted sandboxes in Claude Managed Agents, an option announced in public beta.